**Q: I was sure Claude Fable 5.1 always parallelizes tool calls, yet my bash-and-editor agent often does one call per turn. Is my harness broken?**

It may be working fine, because "always" is too strong. Claude Fable 5.1 usually issues calls in parallel when the request explicitly names several things to fetch. In coding and computer-use loops, the next independent calls are often implied by the task and never requested by name. In that situation the model might issue them one in each turn.

The setups where this shows up include custom coding agents, bash-and-editor harnesses like yours, and computer use. To address it, put this sentence at the end of the current request: "First privately list what you need next; then request every item that doesn't depend on another's result in this one response."